Hana teaches a coding bootcamp and built a Model Context Protocol (MCP) client for her students. A `code_review` prompt takes both a language and a framework. After a student picks Python, the framework suggestions take no account of that choice, because the server never learns it.

MCP completion solves this with the optional `context.arguments` object, which maps already-resolved argument names to their values. For prompts or URI templates with multiple arguments, clients should include previous completions there. The params of her `completion/complete` request then look like this:

```json
{
  "ref": {
    "type": "ref/prompt",
    "name": "code_review"
  },
  "argument": {
    "name": "framework",
    "value": "fla"
  },
  "context": {
    "arguments": {
      "language": "python"
    }
  }
}
```

In this example the server returns the values `["flask"]`. The required `_meta` fields are omitted here but belong in every real request.